An appliance repair shop gives its technicians a tablet assistant that streams from Claude Haiku 5.5 over the Messages API. The owner wants a declined question to get answered by some other model every time, so that nobody in the field is left waiting.

Claude Platform has two ways to continue on another model after a streaming refusal, which is a response that a safety classifier stopped midway. Server-side fallback retries inside the API, and client-side fallback retries in the SDK. On Claude Haiku 5.5, neither one covers everything. Server-side fallback isn't available for that model, and client-side fallback retries only some refusals in a stream.

The tablet app therefore still needs its own refusal path. When a stream ends with `stop_reason` `"refusal"`, it replaces the partial text with a message and removes the declined turn from the history.